Binder Gauntlet, the miniprotein design skill in anthropics/life-sciences, can be extended to check selectivity and species cross-reactivity. The user adds a counter-target, which is a close homologue the binder must avoid, and the orthologues their animal models need. Claude is then asked to refold every shortlisted candidate against each added chain. Results are recorded in section 3 of the validation dossier. The guide estimates the cost: each extra chain adds roughly one screen's worth of jobs.